A run thread in Claude Managed Agents (beta) is the session thread in which one agent of a workflow run works. The workflow is a program the session's agent wrote, and the server creates threads as that program needs them, one for each agent. They behave like other child threads for observation: you can list them, read them and stream them. Tool calls they make can be answered from the primary stream, the session's event stream. Stopping them goes through the agent: ask it to stop the run.